Bidders on a live antiques-auction site ask a Claude-powered assistant about provenance while the clock runs. Every so often the app halts the chat to condense its long history, and a bidder who waits through that pause misses the lot.

The regular compaction loop on the Claude API behaves this way: it sends an on-demand compaction request, which asks Claude for a summary of the conversation, and waits for the reply. Background compaction, also called async compaction, suits a chat that can't stop. The summary request runs alongside the conversation, bidders keep getting answers from the full history, and the returned compaction block is swapped in once it arrives.

The feature is in beta on select models. The app sends `betas=["compact-2026-09-04"]` and puts `compaction={"type": "summarize"}` on the summary request, which counts against rate limits like any other request.